Someone who wants to work with LaunchNotes from inside an AI assistant can find a plugin for that purpose in the Claude plugin marketplace. The marketplace marks this entry as Anthropic verified. The plugin is named LaunchNotes, and the address of its page is claude.com/marketplace/plugins/launchnotes.